**Q: A teammate wants our agent eval to require the exact tool calls from the reference solution. I think that would fail valid solutions. Am I right?**

Your view matches the audit checklist in Anthropic's eval-audit-and-sweep skill, which says a grader should grade outcomes, not paths. A grader that requires an exact tool-call sequence, a specific phrasing or a particular intermediate step will fail a model that solved the problem in a different but valid way. The checklist prefers verifying that the answer is correct and appropriately grounded, for instance that the right reference material was consulted, without dictating the full trajectory the agent takes to get there.